**Half of my tools are public lookups and half need the person's account. I'd hate to force a login screen on someone who only wants the public stuff. Can Claude put off the sign-in?**

Yes, and the feature is called lazy authentication. It is meant for an MCP (Model Context Protocol) server, used in Claude as a connector, in which some tools work without the user's account. People can use those account-free tools right away. The sign-in comes only at the moment Claude reaches a tool that needs the account. With your split, someone could run the public lookups immediately and sign in later, once Claude gets to one of the account tools.